A request trace from a public library's catalog tool shows `anthropic-beta: skills-2025-10-02` on outgoing calls, yet the string appears nowhere in the team's PHP code. The tool manages instruction folders for Claude through `$client->beta->skills`.

The SDK itself is adding the header. On earlier releases, the beta namespace for the Skills API, which manages Agent Skills, sends `skills-2025-10-02` even when no beta names are passed. It stops at these releases:

- Python 1.2.0
- TypeScript 0.122.0
- Go 1.68.0
- Java 2.59.0
- PHP 0.45.0
- Ruby 1.67.0
- C# 12.44.0

The library has two ways to migrate off the header. It can call `$client->skills`, the non-beta namespace, or it can upgrade to PHP SDK 0.45.0 or later, where keeping `$client->beta->skills` works. After either change, deleting a Skill also deletes all of its versions in one call.